# Reply to a forum post: "My agent pushed a branch and then stopped"

> I mounted my repo into a Claude Managed Agents session. The agent fixed the bug and pushed a branch, but there's no PR. What did I miss?

Your agent completed two of three steps. Editing in the mount and pushing with `bash` both worked. The last step is a call to `create_pull_request`, and that tool belongs to the GitHub MCP server. A `github_repository` mount is filesystem-only, so an agent that has just the mount has no such tool. Declare the GitHub MCP server in your agent config.

Adding the server brings two follow-up jobs.

The first is a credential. Every MCP server an agent declares needs one of its own. Credentials live in a vault: reuse one you already have or make one with `vaults.create()`, then add the credential with `vaults.credentials.create()`. The platform decides which credential belongs to which server by comparing URLs, so use the URL of the server you declared. MCP credentials refresh automatically. They are also write-only, which means you can't read the value back later.

The second is networking. If your environment (the sandbox configuration) is set to `limited`, and it has neither `allow_mcp_servers: true` nor the server's domain in `allowed_hosts`, creating the session will fail with a 400 that names the blocked hosts. That failure is easy to spot. The web tools behave differently under `limited`: an enabled `web_search` or `web_fetch` returns no page or search result when `allowed_hosts` lists no hosts, so check that too if you later switch them on.